**Why doesn't the error text in my `drop_block_probe.py --json` file match what I saw in the terminal? Looks like a bug.**

That difference is intentional. The probe measures preserved-thinking breaks on the Claude API, where models such as Claude Opus 5.5 check replayed `thinking` blocks against the conversation history. For the conversation check's own 400 errors, the JSON stores a reconstruction of the error's fixed form: the block path, the fixed clause and the first-changed-message diagnostic. The server's line itself is never saved. Any other error is cut down to its type and field path, because API validation messages can echo values from the request. When you need the complete message, read the terminal, where the full text still prints.